**Q: Config file with a password in it got printed by a command from Claude's bash tool. Pass the output along as is?**

No. Redact the password first. With the bash tool (`bash_20250124`) on the Claude API, your application runs each command Claude requests and sends back the output in a `tool_result` block. Output reaches Claude only when you return that block in the next request, so your code gets a chance to clean it. Strip credentials and other secrets from the text at that point, after the command completes and before you build the result.

Redaction is one of several controls to add beyond isolating the session in a container or virtual machine. The others are allowlist validation, resource limits on the shell process, and logging of every command and its output.